In a 400 `invalid_request_error` from the Claude Messages API, the words `Tool names must be unique` mean that two entries in the request's `tools` carry the same name. The API returns the error before it calls Claude. Give each custom tool a name of its own. If the conversation already contains calls to the tool that you rename, edit those earlier calls in `messages` so that they use the new name as well.